**A signed-out developer is invisible in hook telemetry**

When a developer signs out and keeps using Claude Code, the Enterprise Admin Console's hooks don't run in those sessions, and the sessions never show up in the organization's OpenTelemetry collector. A computer's presence in the collector therefore doesn't prove that every session on it had the hooks. Other sessions that send no telemetry are absent in the same way. Checking the collector's `host.name` values against the organization's own computer list exposes machines that aren't reporting, and requiring the sign-in with managed settings stops signed-out use without the hooks.